The vendor that hosts Dana's inventory service told her to "send the key in `x-api-key`." She is adding the service's remote MCP (Model Context Protocol) server to Claude by URL and isn't sure whether that name is allowed.

It is. In Claude's **Add custom connector** dialog, **Request headers** holds fixed values that Claude sends on every request to the server, and its list of header names offers standard authentication and routing names such as `authorization`, `x-api-key`, and `x-auth-token`. Every connector can use the names in that list, so Dana selects `x-api-key` and enters her key as the value.

Had the vendor asked for a name that the list lacks, she would choose **Custom header** and type it. That route has a condition: Anthropic must have approved the custom name, and Claude rejects the save with an error when it hasn't.